Anthropic's 2026 Agentic Coding Trends Report argues that the AI transformation of software development is fundamentally collaborative. It describes AI as a constant collaborator and sets out what effective use demands: thoughtful set-up and prompting, active supervision, validation, and human judgment. The report says these requirements apply especially to high-stakes work.